**Q: We're a small consultancy with no plugin to offer. Building one is the only way into the Claude Marketplace, isn't it?**

No, publishing a plugin is one of three ways in. Under the heading "Bring it to the Claude Marketplace," companies are invited to publish a plugin, list an agent or product, or join the partner network. These routes match the marketplace's three parts. Plugins connect apps, data and tools to Claude, agents and products are Claude-powered software sold by partners, and the Claude Partner Network includes the consulting partners and system integrators who help organizations build their AI strategy and implement Claude.